Halfway through a refactor of her thesis analysis scripts, a graduate student named Lucía wonders what happens if Claude produces a malformed request for an action, one that the program cannot read. Does the whole turn fail on the spot?

In Claude Code, such a request is an unparseable tool call: Claude asked to use a tool, but the call could not be parsed. Release 2.1.307 improved how Claude Code recovers from this. It now retries the call up to twice, and only after those retries does it end the turn with an error.

For Lucía, this means that on version 2.1.307 or later one unparseable call leads to a retry first. The limit is two retries, so a call that remains unparseable still ends the turn with an error.